# Code review: listing active Compliance API keys in a shell script

A teammate submitted this bash script to print the active keys from the Compliance API's Get effective organization settings endpoint, whose `api_keys` array covers the keys configured for the organization hierarchy.

```bash
curl https://api.anthropic.com/v1/compliance/organizations/$ORGANIZATION_ID/settings \
    -H "Authorization: $ANTHROPIC_COMPLIANCE_API_KEY" \
  | jq '.api_keys[] | select(.is_active == "true") | {id, name, scopes}'
```

**The authorization scheme is missing.** When the Compliance API key travels in the `Authorization` header, it is a bearer token, so the header should read `Authorization: Bearer $ANTHROPIC_COMPLIANCE_API_KEY`.

**No version header is sent.** Add `anthropic-version: 2026-10-21`.

**The filter compares a boolean with a string.** `is_active` arrives as a JSON boolean, such as `true`. Testing it against `"true"` never matches, so the filter would print nothing.

**The output could say more.** Besides `id`, `name` and `scopes` (an array of strings), each entry has `created_at`, `created_by_id`, `is_active`, `expires_at` and a `type` of `"compliance_api_key"`. The two timestamps are date-time strings in the form `"2019-12-27T18:11:19.117Z"`. Keep in mind that `created_by_id` can be null.

The pull request description also asked whether a later version could print the keys themselves. It cannot, since this endpoint never returns secret values.

Suggested revision:

```bash
curl https://api.anthropic.com/v1/compliance/organizations/$ORGANIZATION_ID/settings \
    -H 'anthropic-version: 2026-10-21' \
    -H "Authorization: Bearer $ANTHROPIC_COMPLIANCE_API_KEY" \
  | jq '.api_keys[] | select(.is_active == true)
        | {id, name, scopes, created_at, expires_at}'
```